**Worked example: reading the Codetenet listing field by field**

A developer browsing the Claude plugin marketplace opens the entry for Codetenet and wants to settle three things: who made it, what its tier means, and what comes with it.

| Field | Value for Codetenet |
|---|---|
| Made by | Kasadara Technology Solutions |
| Developer tier | Verified |
| Categories | Engineering, Code |
| What's included | `software-engineering` (Skill) |

**Step 1: identify the maker.** The "Made by" field names Kasadara Technology Solutions, and the plugin is filed under both Engineering and Code.

**Step 2: interpret the tier.** The marketplace explains the label this way: "Verified plugins come from developers whose identity Anthropic has verified." Since Codetenet is in the Verified tier, the developer can conclude that Anthropic has verified the identity of the plugin's maker.

**Step 3: check the contents.** Under "What's included" there is a single item, and its type is Skill. The names differ: the plugin is called Codetenet, while the skill inside it is called `software-engineering`.

**Step 4: read what the skill is for.** According to its description, `software-engineering` reviews or improves software engineering decisions and code quality, and it does so using established principles and laws. The requests it is meant for include architecture evaluation, implementation planning, code review and debugging. If the developer's next task is a code review, that task is one of the uses the skill names.